# The path of a span: from an Anthropic SDK call to an observability platform

OpenTelemetry describes an application's work as *spans*, each covering one operation, and groups related spans into a *trace*. When an application calls Claude through the Anthropic SDK, the SDK can contribute spans of its own. Following one of them shows which component does what.

**Origin.** Two kinds of work produce a span. Each request that the SDK sends can get one, and so can each tool use that the SDK's tool runner executes. An agent that makes three requests and has the tool runner execute two tool uses does five pieces of work that the SDK can trace.

**Emission.** The SDK emits the span inside the developer's application.

**Delivery.** An *exporter* is the OpenTelemetry component that sends spans to a destination. The application's exporter carries the SDK's spans to the observability platform.

**Display.** In the observability platform, the SDK's spans appear nested in the application's own traces. A developer looking at a trace of the application's work sees the Claude requests and tool uses inside it.

The feature has stable status. It is stable on each of seven platforms:

1. Claude API
2. Claude Platform on AWS
3. Amazon Bedrock
4. Amazon Bedrock (bedrock-runtime)
5. Microsoft Foundry
6. Claude Models on Google Cloud (Anthropic managed)
7. Claude Models on Google Cloud (Google managed)